**`CLAUDE_CODE_DISABLE_FAST_MODE`**

`CLAUDE_CODE_DISABLE_FAST_MODE` is a Claude Code environment variable that, when set to `1`, disables fast mode entirely. Fast mode is the high-speed configuration that makes supported models up to 2.5x faster at a higher cost per token, and users normally toggle it with the `/fast` command. The variable can be exported in the shell:

```bash
export CLAUDE_CODE_DISABLE_FAST_MODE=1
```